**When do I enable the models in Model Garden for an EFS project?**

*New to this. I'm writing our setup checklist for Enterprise Frontier Safeguards on Claude Models on Google Cloud (Google managed), and I can't place this step.*

It goes near the end, after your Anthropic account team confirms that Google has enrolled the project in Enterprise Frontier Safeguards (EFS), which is in beta (Preview, in Google Cloud's terms). From that confirmation, the checklist has three items:

1. Turn on the `aiplatform.googleapis.com` service in the project that calls Claude.
2. Enable each model that you plan to use in Model Garden.
3. Wait 15 minutes before sending any requests.

Put the 15-minute wait in the checklist as its own line, so that nobody fires the first request straight after enabling the models.